**Q: I'm new to evals. I have test inputs, and my Claude app produces an answer for each. How do I get from a pile of answers to a result, and is there one standard way?**

For every input, the eval has to convert your app's output into either a score or a pass/fail. That conversion is the grading method, and no single one suits every app.

Match the method to the shape of the output by asking whether the output space is constrained or open-ended. A number, a label from a closed set or structured data is constrained, and a programmatic check such as exact match or schema validation fits. Free-form prose with many valid phrasings is open-ended. A programmatic check is brittle there, so use a judge instead.